**Measuring days from sign-up to badge**

How long does it take a new consultant to earn a course badge? Amara, who runs onboarding at a consulting firm, has been asking people to forward screenshots with dates. The Claude API's List Academy Enrollments endpoint, `GET /v1/organizations/academy/enrollments`, holds both dates in each enrollment, the record of one member's progress in one Claude Academy course.

The `created_at` field is the RFC 3339 timestamp of when the member first enrolled. The `badge_issued_at` field is the RFC 3339 timestamp of when the member's badge for the course was issued, and it is null while the member has no badge. With `2026-12-03T16:20:00Z` and `2026-12-08T18:04:10Z`, the gap is just over five days. Amara skips the null rows when averaging.

Her firm needs a Claude Enterprise organization and an Admin API key with the `read:academy` scope. Claude Platform (Claude Console) organizations and those with HIPAA readiness enabled cannot call the endpoint.